**No URL in the refusal line**

The text that tells Claude about blocked navigations never says which URL was blocked, and it is a single line however many were refused. Native dialogs that the driver dismissed are summarized differently: one line apiece for the first three, then a count of the rest. The SDK places all of this outside the `browser_state` block, since neither event is an API state change. A driver for the browser toolset (beta, Python and TypeScript) reports these events as `BetaNavigationRefused` and `BetaDialogDismissed`.